# Handover note: on-call for the MCP tunnels

To whoever picks up the pager next week,

Here is what I wish I had known about our Claude Enterprise MCP tunnel stack installs.

**Check which kind of tunnel you are looking at.** Open the tunnel's page in claude.ai. A **Beta** badge, a **Beta token**, or the absence of a **Connect tokens** section marks a research preview tunnel. Those tunnels have their own path for upgrading from research preview, so read that first.

**Editing is half the job.** A changed setting on a running install does nothing until you apply the change. I once edited a value, went to lunch and wondered why the behavior was the same. One of our clusters deploys through Argo CD and another through `kubectl apply`. For both, use the Helm instructions, unless the instructions call out your tool by name.

**Search `values.yaml` before you paste.** When a key shows up twice, Helm silently keeps the later block. A snippet appended at the bottom like this replaces everything under the `gateway` block above it:

```yaml
gateway:
  drainSeconds: 90
```

Put the new line under the existing key instead. To see which values the chart has, run `helm show values` with the chart address.

**A missing chart digest is recoverable.** If you can't find the digest that a Helm install used, look up the installed version and its digest in the MCP tunnel releases. Upgrading to a new release is the other way out.

Good luck,
Renée